A consultant advises three clients in one week: a law office drowning in long files, an analyst team combing through company accounts, and a help desk juggling manuals. All three want AI answers they can trace back.

Anthropic's June 23, 2025 announcement of Citations, an API feature that grounds Claude's answers in supplied documents, names an example use case matching each client. Document summarization produces concise summaries of long documents such as case files, with each key point linked to its original source. Complex Q&A gives detailed answers across a large corpus such as financial statements, with each response element traced to specific sections of the relevant texts. Customer support systems answer complex queries by referencing multiple product manuals, FAQs and support tickets, always citing the exact source of information. Anthropic says such solutions offer enhanced accountability.